Should a bike shop's catalog tool fetch everything that appears when it asks what its Claude agent's run left behind? The developer's loop currently assumes so and requests each entry without looking at it.

Claude Managed Agents (beta) marks each listed file with a `Downloadable` property, and C# code should check it first. Download a file only when the property is `true`, and move past it otherwise:

```csharp
var files = await client.Beta.Files.List(new() { ScopeID = session.ID, Betas = ["managed-agents-2026-04-01"] });
await foreach (var file in files.Paginate())
{
    if (file.Downloadable != true) continue;
    using var download = await client.Files.Download(file.ID);
    // Save it under file.ID.
}
```

Written as `!= true`, the test lets through only the files positively marked as downloadable and skips every other case. The `ScopeID` filter selects the session and needs the `Betas` value shown.